**Fetching an External Storage record from the command line**

To view one of your organization's External Storage buckets from a shell, set `EXTERNAL_STORAGE_ID` to its ID (which starts with `estrg_`) and `ANTHROPIC_API_KEY` to your key, then run:

```bash
curl https://api.anthropic.com/v1/organizations/external_storage/$EXTERNAL_STORAGE_ID \
    -H 'anthropic-version: 2026-10-21' \
    -H 'anthropic-beta: efs-2026-10-01' \
    -H "Authorization: Bearer $ANTHROPIC_API_KEY"
```

Claude Platform on AWS uses a different host and AWS SigV4 signing. The command shown calls the Claude API's beta Get External Storage endpoint directly.